AWS organization policies belong on the checklist when an Enterprise Frontier Safeguards (EFS, beta) customer-owned Amazon S3 bucket stops working. How you restore such a bucket depends on what changed, and a policy that now excludes Anthropic is one possible cause, next to removed IAM roles and a disabled KMS key. The repair for this cause is made in the policy itself: add Anthropic's AWS account to it.